Connecting an AWS account, Google Cloud project, or Azure subscription to your Anthropic organization, so that approved programs can apply to Claude usage there, normally starts with entering the account's ID. After a short setup runs in the cloud, the outcome is checked in the same place where the ID was entered. That place is the Verification Portal, which organizations also use to request Anthropic's programs. One tool therefore covers the program request, the ID entry, and the check.